**Q: In Claude Code's `modelPicker` setting, does each row need an official Anthropic model ID? And if I label a row "Opus (production)", does that label select Opus?**

No on both counts. `modelPicker` (Claude Code v2.1.242 or later) defines the rows of the `/model` picker, and each row's `model` value is taken verbatim. It accepts whatever the `--model` flag accepts: an alias such as `opus`, an Anthropic model ID, or a provider-format ID for Amazon Bedrock, Google Cloud's Agent Platform, Microsoft Foundry or an LLM gateway.

The `label` is display text only. It changes what the picker shows and has no effect on which model Claude Code runs. A row labeled "Opus (production)" runs Opus only if its `model` value points to an Opus model.